A trade journalist covering financial technology needs an executive on the record about why a firm would commit to one AI supplier for the long run. Charlie Tafoya, Co-Founder and CEO of Chronograph, addressed this in Anthropic's case study on his company, a portfolio monitoring and analytics platform for institutional private equity investors. "Anthropic's commitment to AI safety makes them the partner we want for long-term LLM implementation across our company and client use cases," he said, where LLM stands for large language model. He then turned to the clients that the two companies share: "Claude for Financial Services enables us to provide seamless, secure data exchange for our mutual clients within a trusted technology ecosystem." Both statements are Tafoya's views and should be quoted under his name.